**`opusplan[1m]` rejected by `/model` before v2.1.265**

The `opusplan[1m]` alias spelling was rejected by Claude Code's `/model` command in versions before v2.1.265. The command answered with the `Model '...' not found` error, the one used when a model's existence can't be confirmed. Anyone still on one of those versions can update Claude Code, or skip the command and set the model in settings or with `--model` instead.